Anyone who wants to change how the Model Context Protocol (MCP) project communicates, whether that means its channels, its rules for private channels, or where it records decisions, does so with a Process SEP. SEP stands for Specification Enhancement Proposal, and the one that put this communication policy in place was SEP-994. Behavior in every one of the project's channels is governed by a separate document, the MCP Code of Conduct.